**Automating member invites for a claude.ai Enterprise organization**

A company on Claude Enterprise wants a script that invites new hires and lists current members through the Admin API. Instructions written for Claude Console organizations would have it create a Console Admin API key, but that is the key type for a different kind of organization. Because the company's organization lives in claude.ai on the Enterprise plan, its script authenticates with an Enterprise Admin API key, created in claude.ai. Organizations on the claude.ai Team plan can't use the Admin API at all.